Shoppers ask a camera comparison assistant narrow questions, such as the weight of one lens. Each web lookup brings back plenty of unrelated material, which takes up tokens and surrounds the one useful detail. The developer is considering a hand-written step that prunes the results.

Dynamic filtering in the Claude API's web search and web fetch tools does this job. Claude writes and executes code to filter search results before they reach the context window, which improves accuracy and token efficiency. The feature is supported by `web_search_20260209`, `web_fetch_20260209` and later versions, on Claude 4.6 and later models, Fable and Mythos included. It is built into those tool versions and activates automatically, so declaring one is enough:

```json
{ "type": "web_search_20260318", "name": "web_search" }
```